**What comes back from the token endpoint when someone signs in with Claude? I assumed I'd use the access token to look up the user.**

You won't need it for that. Signing in with Claude, which is in beta, puts the person's details in the ID token, so the sign-in flow has no use for the access token. The token response still includes one, in `access_token`, and it stays valid for 1 hour.

Three other fields accompany it. `token_type` has the value `Bearer`. `expires_in` is `3600`, the same one hour counted in seconds. `scope` lists the scopes that were granted. To learn who signed in, request the `openid` scope and read `id_token`, a signed JWT that you validate before trusting its claims.